The CLAUDE.md of Claude Cookbooks (anthropics/claude-cookbooks) tells contributors to use current Claude models and lists four model IDs:

- Opus: `claude-opus-5-5`
- Sonnet: `claude-sonnet-5-5`
- Fable: `claude-fable-5-1`
- Haiku: `claude-haiku-5-5`

It directs readers to platform.claude.com/docs for the latest versions. The file also says always to use the non-dated alias and never a dated model ID, giving `claude-sonnet-4-5-20250929` as an example of what to avoid.